Three decisions pile up during tuning of a language-neutral code-review bot on the Claude API: whether its tool descriptions may be edited, which fix to attempt now, and whether another round is worth paying for. The developer dreads three separate essays in the chat.

Eval hill-climbing, the workflow reached through the `/claude-api hillclimb` command that improves an app against a fixed eval, puts decisions like these through the `AskUserQuestion` tool instead of free-text prose. The format has set limits:

- One call batches up to four related questions.
- Each question has two to four concrete options.
- The recommended option is listed first and labelled "(Recommended)".
- The tool adds a free-text option itself.

The bot's three decisions on scope, next change and another round fit one call. Where `AskUserQuestion` is unavailable, as in headless runs, the fallback is one short question at a time.